Smart Reports MCP is off by default. As of Anthropic's Dec 17, 2026 Claude changelog entry, it is in beta for eligible Claude Enterprise organizations, and three groups can use it: Owners, admins, and custom roles with Analytics access. The feature lets those people ask Claude in a chat how their organization uses Claude, after it has been turned on.